**Reference: where the ip-legal cold-start interview records early answers**

The cold-start-interview skill in the ip-legal plugin (IP Counsel, in Anthropic's claude-for-legal repository) writes the user's practice profile to `~/.claude/plugins/config/claude-for-legal/ip-legal/CLAUDE.md`. Answers from Part 0 and Part 1 go into named sections of that file.

- **`## Company profile`** holds a `**Practice setting:**` line, which states whether the user is, for example, a solo practitioner, a larger firm or in-house. The skill tells Claude to shape the approval matrix in the enforcement posture to fit that setting.
- **`## Who's using this`** and **`## Available integrations`** are written at the end of Part 0, and they are placed immediately after `## Company profile`.
- **`## Outputs`** is updated in the same step so that the work-product header is conditional on the user's role.
- **`## Matter workspaces`** depends on the practice setting. It is set to `Enabled: ✓` for private-practice settings and left off for in-house users.
- **`## IP practice profile`** receives the IP areas that the user works in, such as trademark or patent.

The entry in `## IP practice profile` also controls the length of the remaining interview. Claude is instructed to calibrate what follows by skipping playbook questions in any area the user does not practice. A user who picks "all" of the practice areas goes through every part of the interview, while a narrower selection drops the questions that do not apply.